Gene filtering, as described in the scverse quality control guidelines of the single-cell-rna-qc skill in Anthropic's bio-research plugin, is the step that removes rarely detected genes from a single-cell RNA-seq dataset. It comes after cell filtering, and the recommended cutoff is detection in fewer than 20 cells. The guidelines credit the step with three benefits: it reduces dataset size, it speeds up computation, and it removes noisy genes. They also warn that very rare markers may be lost.